A label like **API / Terraform read-only mode** suggests that API calls or Terraform runs get restricted, yet they don't. The limits fall on people editing by hand in claude.ai and Slack. Scripts see the same response from every endpoint of the Claude Tag API, a beta for Claude Enterprise organizations, regardless of the setting's state. The feature behind that label is Claude Tag read-only mode.